A data engineer building a library of Medicaid documents for North Carolina, Indiana and Missouri assumes every file will be a PDF, and wants to check before writing the parser. According to the state Medicaid policy checklist in the fraud-detection skill of Anthropic's anthropics/healthcare repository, Missouri breaks that assumption. MO HealthNet has about 40 program manuals, and its `/media/pdf/<slug>` wrapper pages lead to dated DOCX files in most cases, and to PDFs in others.

The other two states do publish PDFs. North Carolina offers about 150 numbered Clinical Coverage Policies as direct-download PDFs. Indiana offers about 60 IHCP Provider Reference Modules as per-topic PDFs at `/files/modules/<slug>.pdf`. For all three states, curl, the command-line download tool, works without a login.